A request loop built around Claude's web search tool on the Messages API has two unfinished states to handle. In one, a search and a tool that your application executes were requested in a single group of parallel calls. The API holds the search until you supply your tool's results, then runs it in that next request; this state is `stop_reason: "tool_use"`. In the other, a lengthy search turn was interrupted by the API and resumes when the assistant message is resent without edits, or through a resumption token under Resumable Messages (beta); this state is `stop_reason: "pause_turn"`.